**Q: I run a sales team and I'm fairly new to Claude plugins. My impression is that the Highspot by Seismic plugin is meant for the people doing the selling. Have I got that right?**

Yes, sellers are the intended users. The Claude marketplace listing for Highspot by Seismic says the plugin embeds Highspot by Seismic tools, insights and agents directly in "your sellers' AI workflows," wording that addresses whoever has sellers working for them. The listing also gives a purpose for doing so: "to accelerate sales velocity and increase productivity to win more deals." That phrase is the listing's own statement of what the plugin aims at, so it should be read as a goal and not as a measured result.